**Plugin auto-update in Claude Code**

Auto-update is a per-marketplace setting in Claude Code, where a marketplace is the catalog a plugin was installed from. When it is on for a marketplace, Claude Code updates the plugins you installed from that marketplace in the background. The security consequence is that the files you reviewed can change on disk. You can turn auto-update on or off separately for each marketplace.